`client.beta.organization.rbac_groups.members.add` is how the Python SDK places an organization member in a Claude Enterprise group. The person is identified by `user_id`. Underneath is the Admin API endpoint `POST /v1/organizations/rbac_groups/{rbac_group_id}/members`, which requires `write:rbac_groups` and responds with an `rbac_group_member` object. The user has to belong to one of your enterprise's organizations already (404 otherwise), and `scim` groups reject the request with 400.

```python
import anthropic

client = anthropic.Anthropic()

member = client.beta.organization.rbac_groups.members.add(
    "rbac_group_01UvWxYzAbCdEfGhIjKlMn", user_id="user_01AbCdEfGhIjKlMnOpQrSt"
)

print(f"email: {member.email}")
```